**Q: Which environment variable points my app at the Zoom Video SDK libraries on Linux, and what goes in it?**

The variable is `LD_LIBRARY_PATH`, the list of directories searched for shared libraries at run time. The Qt5 dependencies guide in the partner-built Zoom plugin, found in Anthropic's knowledge-work-plugins repository, sets it as the fourth and last setup step by appending the SDK library directory to the existing value:

```bash
export LD_LIBRARY_PATH=$LD_LIBRARY_PATH:/path/to/lib/zoom_video_sdk
```

Replace `/path/to` with the actual location on your machine. The `lib/zoom_video_sdk` directory is the one that holds the SDK's bundled Qt5 libraries once they have been copied from the samples and given their unversioned symlinks.